**Millentic and its connector for Claude**

Millentic links the systems a company runs its business on, such as webshops, ERPs (enterprise resource planning systems) and CRMs (customer relationship management systems), to a data warehouse that belongs to the company. The Millentic connector, listed in the Claude marketplace, brings that data into Claude. Its stated purpose is querying business data and building dashboards, automations and internal apps.

The intended users are finance and operations teams, described in the listing as those "who need reliable numbers and want their reporting under control." A Millentic account is required.

**How a question is answered.** Users ask in plain language and the answer comes from live data. Millentic's listing describes four steps that Claude takes:

1. It finds the right tables.
2. It builds the query.
3. It checks the query.
4. It shows the result directly in the conversation, as a table, a pivot or a chart.

**How definitions stay stable.** A business rule is a definition that a company applies to its own figures. The listing's example is what counts as revenue. According to the listing, Claude remembers the business rules that a user teaches it when working through the connector, so that answers stay consistent across conversations. On that account, a finance team that has taught Claude its definition of revenue in one conversation can expect a revenue question in a later conversation to be answered under the same definition.